**Troubleshooting: the API rejects a Managed Agents definition with MCP servers**

*Symptom.* Creating an agent in Claude Managed Agents (beta) fails after you add Model Context Protocol (MCP) servers. An agent declares these servers in its `mcp_servers` array and exposes their tools through `mcp_toolset` entries in its `tools` array.

*Check the pairing first.* The API rejects two kinds of mismatch. An unreferenced server is an `mcp_servers` entry that no `mcp_toolset` points to. A dangling toolset is an `mcp_toolset` whose `mcp_server_name` matches no declared server. This fragment has both problems, because the names differ:

```json
{
  "mcp_servers": [
    { "type": "url", "name": "github", "url": "https://api.githubcopilot.com/mcp/" }
  ],
  "tools": [{ "type": "mcp_toolset", "mcp_server_name": "gh" }]
}
```

Changing `"gh"` to `"github"` repairs both.

*Count the servers.* One agent can declare no more than 20, and no two entries in the array may share a name.

*Inspect each server entry.* All of `type`, `name`, and `url` must be present. The only permitted `type` is `"url"`, a name runs from 1 to 255 characters, and a URL is limited to 2,048 characters.

*Review per-tool settings.* If a toolset has a `configs` array, each item accepts `name`, `enabled`, and `permission_policy`, and nothing else. Items copied from the built-in agent toolset may carry a `type` field, which MCP tool entries do not take. Remove it, along with any web settings meant for `web_search` or `web_fetch`, since those do not apply to MCP tools.